**Array and scalar forms of `fallbacks`, matched to beta headers**

`fallbacks`, the beta refusal-fallback parameter of the Claude Messages API, comes in two shapes, and the `anthropic-beta` header has to suit the shape.

| Form | `server-side-fallback-2026-06-01` | `server-side-fallback-2026-07-01` |
| --- | --- | --- |
| Array, `[{"model": "claude-opus-4-8"}]` | Works | Works |
| Scalar, `"default"` | Not sufficient | Required |

Only those two dates are valid. A `server-side-fallback-*` value with any other suffix makes the API return a 400.